The Claude API's beta Project Tag Keys reference documents seven error codes, and every one of them uses HTTP status 400:

- `tag_key_archived`
- `tag_key_not_list`
- `tag_value_archived`
- `tag_value_not_on_list`
- `too_many_listed_tag_values`
- `too_many_unlisted_tag_values`
- `unknown_tag_key`

Each code has its own `details` object, which carries an `error_code` field. For `tag_key_archived`, that object is `BetaTagKeyArchivedErrorDetails`:

```
details: BetaTagKeyArchivedErrorDetails
  error_code: "tag_key_archived"
```